**Q: Sourcegraph has users all over the world. Did Claude's feedback analysis help with issues in particular regions?**

According to Anthropic's case study, it did. The study says that Claude's analysis let Sourcegraph identify and address regional performance feedback, which led to more tailored solutions for its global user base. It credits this approach with contributing to improved customer satisfaction and retention through faster issue resolution. Retention was one of the company's stated goals in using Claude for Work on community feedback: Justin Dorfman, Sourcegraph's Open Source Community Manager, said that listening to customers was needed to reduce churn and increase retention.